**Source Data in the NIH/FDA Clinical Trial Protocol Template**

The clinical-trial-protocol skill in Anthropic's anthropics/healthcare repository includes an NIH/FDA protocol template for Phase 2 and 3 trials run under an Investigational New Drug (IND) or Investigational Device Exemption (IDE) application. Section 10.1.9.1 of the template defines source data as "all information, original records of clinical findings, observations, or other activities in a clinical trial necessary for the reconstruction and evaluation of the trial." Electronic source data are data whose initial recording was in electronic form.

The template's examples, which it says are not exhaustive, cover many kinds of record. Written records include hospital records, clinical and office charts, laboratory notes, memoranda and pharmacy dispensing records. Participants' memory aids or evaluation checklists count, as do audio recordings of counseling sessions and data recorded by automated instruments. The list also names microfiches, photographic negatives, microfilm or magnetic media, x-rays, and participant files held at the pharmacy, the laboratories and medico-technical departments. Copies or transcriptions appear on the list when they have been certified after verification as accurate and complete.

Two rules govern the case report form (CRF). First, a CRF may be used as a source document. A protocol that takes this approach should say which data will be collected on CRFs and which will be collected from other sources. Second, the CRF cannot acceptably be the only record that a person was included in the study. Participation should be captured in the participant's medical record, so that anyone who accesses that record has adequate knowledge that the patient is taking part in a clinical trial.